# Worked Example: Rolling Back a Bad Plugin Release

On Tuesday a Claude Enterprise team ships a new version of its `sales-toolkit` plugin, and by noon members report that a skill misbehaves. The fix goes through the Plugins API, which is available to Claude Enterprise organizations only, using plain HTTP and an Enterprise Admin API key.

**Step 1: Check the key's scopes.** A rollback both reads and writes. `GET` endpoints accept `read:plugins`, while `POST` and `DELETE` endpoints accept `write:plugins`, so a key holding both scopes covers every step below.

**Step 2: Look up the plugin.** With no SDK or CLI involved, the request supplies its own headers:

```http
GET /v1/organizations/plugins/plugin_01Hq3vX8kZcN2mB7pR4tY9wL
x-api-key: <Enterprise Admin API key>
anthropic-version: 2026-10-21
```

In the plugin object, `served_version_id` identifies what members receive and `latest_version_id` identifies the newest stored version.

**Step 3: Find the last good version.** `GET /v1/organizations/plugins/{plugin_id}/versions` returns the version history, and `GET /v1/organizations/plugins/{plugin_id}/versions/{version}` shows a single entry. To compare the actual files, append `/content` to that second path, which downloads them.

**Step 4: Change what is served.** `POST /v1/organizations/plugins/{plugin_id}` chooses the version members are served. Any request with a JSON body adds a third header, `content-type: application/json`.

**Step 5: Ship the repair.** The corrected build is uploaded with `POST /v1/organizations/plugins/{plugin_id}/versions`, and the endpoint from step 4 promotes it.

Three neighboring endpoints play no part in a rollback. `POST /v1/organizations/plugins` uploads an entirely new plugin, `GET` on that path lists the plugins in the organization, and `DELETE /v1/organizations/plugins/{plugin_id}` deletes a plugin.